**Q: So redeeming a fallback credit token makes the retry free, right?**

Not free, only cheaper. Fallback credit (beta on Claude Platform, header `fallback-credit-2026-07-01`) adds no charge of its own, but the retry is still billed. One group of tokens changes price: those that the refused request read from its cache. On the retry they cost the fallback model's cache read price, where they would otherwise cost its cache write price. The fallback model is the one you retry on, and cache read prices differ by model, so look up the rate for the model you choose. On Claude Opus 4.8, for instance, cache reads are $0.50 per million tokens. Everything else on the retry is billed at the usual model prices.